# Questions and answers: what Claude's Microsoft 365 connector can do

The Microsoft 365 connector is available on the Free, Pro, Max, Ultra, Team, and Enterprise plans. These answers apply to work and school accounts, which require a Microsoft Entra tenant.

**Can a member connect before the tenant gives admin consent?**
No. The member sees an error saying an administrator must grant app permissions, and the connection keeps failing until a Microsoft Entra Global Administrator approves them.

**Which files can Claude read?**
From SharePoint and OneDrive, Claude reads Word, Excel, and PowerPoint files, including the older .doc, .xls, and .ppt formats. It also reads PDF and plain-text formats such as .txt, .md, and .csv. OneNote and other formats can't be read.

**Does it work with enterprise search?**
Yes. With enterprise search enabled, Microsoft 365 is queried together with other connected services, giving unified search across Slack, Google Workspace, Microsoft 365, and more.

**Can Claude change data in Microsoft 365?**
Only after an Entra admin grants write scopes. Until then the integration is read-only. With write tools on, Claude can:

- send email and manage drafts
- manage calendar events
- update mailbox settings
- create and update files in OneDrive and SharePoint
- post or reply in a Teams channel, send a chat message, or start a new chat on the user's behalf

Every one of these actions stays within the member's existing Microsoft 365 permissions.

**Can Claude administer Teams once write tools are on?**
No. In Teams it can only send messages, and it can't alter settings or permissions.